The organization admin of an e-learning company has set up a Claude Platform workspace for each product team, yet engineers keep making credentials in the default one. Reminders in the team chat haven't changed the habit.

The Claude Console can enforce this. An organization admin can turn off creation of Developer API keys, the secrets sent with requests to call Claude, on the Security page (`platform.claude.com/settings/security`). Two settings are available:

* **Allow creating new API keys** controls the whole organization.
* **Allow creating new API keys in default workspace** controls only keys scoped to the default workspace.

Her problem calls for turning off the second one. The default workspace has no member list, so organization developers and admins can otherwise create personal and workspace keys there. If she wanted to halt key creation across the entire organization, she would turn off the first setting.